**Q: My understanding is that the floor map in Claude for Manufacturing's daily production report reuses numbers the report already has, with no second OEE calculation. Is that right?**

Yes. The `daily-production-report` skill tells Claude to compute nothing new for the floor schematic. For each machine whose mapping to a data asset is `confirmed`, it reads that machine's row from the figures block, which holds the numbers the report has already computed. The values read are OEE (overall equipment effectiveness), availability, performance, quality, downtime minutes and the start of an open outage, if there is one.

The schematic is drawn as inline SVG built in code, with those numbers baked in. Its canvas proportions come from `canvas_aspect`.